# How to assemble the second request of a Claude text editor conversation (Python SDK)

Suppose `claude-opus-5-6` has the text editor tool and a report of a syntax error in `primes.py`, and its first reply ends with `"stop_reason": "tool_use"` and a `view` request. The application has to read the file and send its contents back through the Messages API.

```python
client = anthropic.Anthropic()

response = client.messages.create(
    model="claude-opus-5-6",
    max_tokens=1024,
    tools=[{"type": "text_editor_20250728", "name": "str_replace_based_edit_tool"}],
    messages=[
        {"role": "user", "content": "There's a syntax error in my primes.py file. Can you help me fix it?"},
        {"role": "assistant", "content": [
            {"type": "text", "text": "I'll help you fix the syntax error in your primes.py file. First, let me take a look at the file to identify the issue."},
            {"type": "tool_use", "id": "toolu_01AbCdEfGhIjKlMnOpQrStU",
             "name": "str_replace_based_edit_tool",
             "input": {"command": "view", "path": "primes.py"}},
        ]},
        {"role": "user", "content": [
            {"type": "tool_result",
             "tool_use_id": "toolu_01AbCdEfGhIjKlMnOpQrStU",
             "content": '1: def is_prime(n):\n2:     """Check if a number is prime."""\n...'},
        ]},
    ],
)
```

The `content` string is shortened here; a real reply holds the file's text.

1. **Repeat the `tools` list from the first request.** Its entry has two distinct strings. `text_editor_20250728` belongs in `type`, and `str_replace_based_edit_tool` belongs in `name`. Claude's `tool_use` blocks carry the second one.
2. **Start `messages` with the original prompt.** The user's question stays in first position.
3. **Replay Claude's turn.** The `assistant` message includes both its `text` block and its `tool_use` block.
4. **Finish with the result.** The file's contents travel in a `user` message, inside a block whose `type` is `tool_result`.
5. **Link the result to the request.** Copy the `id` of the `tool_use` block into `tool_use_id`. In the code above, the same `toolu_01AbCdEfGhIjKlMnOpQrStU` value appears in both places.

Only after this request does `claude-opus-5-6` have the text it needs to propose a `str_replace` fix.